An nf-core/rnaseq samplesheet is a CSV file with four columns, according to the version 3.22.2 reference in the nextflow-development skill of Anthropic's Bio-Research plugin. Three are required: `sample`, an alphanumeric name that may contain underscores; `fastq_1`, the absolute path to the R1 read file; and `strandedness`. The fourth, `fastq_2`, holds the absolute path to the R2 read file. It is optional and stays empty for single-end data.

```csv
sample,fastq_1,fastq_2,strandedness
CONTROL_REP1,/path/to/ctrl1_R1.fq.gz,/path/to/ctrl1_R2.fq.gz,auto
```